A single look at the rules at the start is not how Claude handles a development associate's questions about donor data in one nonprofit example. Every question she raises, whether about connecting tools or about sharing the donor list, sends Claude back to her organization's AI use policy, and Claude reports what the policy states. The example comes from the Claude Academy tutorial called "Claude for nonprofits in action: AI policy".